A brewery group that uses a distribution planning assistant built on Claude likes to write its own AWS roles by hand. Its engineer proposes a shortcut: take the trust policy out of a published sample Terraform file and paste it into the group's code. The sample's header even explains how to deploy it, so he assumes it is safe.

That shortcut doesn't work for a customer-held Amazon S3 bucket under Enterprise Frontier Safeguards (EFS) on Claude Platform. The CloudFormation and Terraform copies in Anthropic's documentation show `o-xxxxxxxxxx` where Anthropic's AWS organization ID belongs, and a setup made from them fails **Test setup**. Both headers describe deployment, yet neither copy should be deployed, and no trust policy should be copied from either one.

The brewery group should run only the file from the Create in AWS step of the **Connect storage** dialog box.